**Writing negative tests for my Claude API wrapper. Which token settings should come back as 400 when thinking has a fixed budget?**

Four cases fail under extended thinking, the deprecated mode with thinking type `"enabled"` and `budget_tokens`:

1. `budget_tokens` below 1,024, such as 1,000.
2. `budget_tokens` equal to or larger than `max_tokens` without interleaving, such as 4,000 for both.
3. `budget_tokens` larger than the model's context window with interleaving.
4. `max_tokens: 0`.

Interleaving means thinking between tool calls, which models such as Claude Opus 4.5 do with the `interleaved-thinking-2025-05-14` beta. Case 2 doesn't apply while it is active, so test the two modes separately. Case 4 has a side effect: cache pre-warming can't be done with extended thinking.